**Patent mode of infringement-triage**

Patent mode in the infringement-triage skill, part of the ip-legal plugin in anthropics/claude-for-legal, routes to `/ip-legal:fto-triage` for the detailed framework. FTO stands for freedom to operate. The skill describes this mode as the mirror image of the FTO skill: it uses the same claim charts, the same doctrine-of-equivalents flag and the same all-elements rule, but applies them to an accused product instead of one's own.